`httpx2.alias_httpx()` belongs at the very start of a program, called once, before anything imports `httpx`. It lets tracing tools that patch `httpx`, such as OpenTelemetry's `HTTPXClientInstrumentor` and Sentry's `httpx` integration, see requests from the Anthropic Python SDK, which uses the `httpx2` fork and is invisible to them by default. Its reach is the whole process: after the call, `import httpx` resolves to `httpx2`.

```python
import httpx2

httpx2.alias_httpx()  # once, before anything imports httpx

from anthropic import Anthropic

client = Anthropic()
```